# Change-impact guide: what to touch when a WAG setup evolves

A working setup for workload authorization grants (WAG) in Claude Managed Agents (beta on the Claude API, available by request) has two sides: a `wag` credential in a vault, and the access you gave your agents on the MCP server's authorization server. Different changes affect different sides.

| Change | What it affects |
|---|---|
| A new agent calls the same server | It can share the existing vault. Its access on the authorization server depends on how you registered. |
| The agent needs other scopes | Replace the credential. |
| The server's URL changes | Replace the credential. |
| The server requires an account identifier you didn't set | Replace the credential and set `aud_tenant`. |

**Adding agents.** A `wag` credential says which server to call and says nothing about who is calling. Sharing a vault therefore doesn't merge identities: every agent's grant carries that agent's ID, and every agent gets a separate access token. If you registered the ID of the workspace where sessions run, future agents in that workspace are already covered. If you registered agent IDs, the list must include each agent that calls the server in a multiagent session. An inline agent uses the identity of the session's agent.

**Changing fields.** `mcp_server_url`, `scope` and `aud_tenant` are fixed at creation. The MCP server's documentation tells you which optional ones to set.

**Choosing new values.** Write `scope` as OAuth scopes separated by spaces, such as `tickets:read`. It is only a request, because the authorization server determines what it grants, and dropping the field leads to either the server's default scope or a refusal. `aud_tenant` identifies your account on that server, such as `acme-prod`, and is typically required when you have several accounts there.

Sessions use the credential when you reference its vault at session creation, as with any vault.